**My Linux managed config for Claude Desktop isn't applying and I can't tell why. Is there a log somewhere?**

Look in `main.log`, in the app's logs directory. On Linux that is `~/.config/Claude/logs/`, or `~/.config/Claude-3p/logs/` once the app is running in third-party (3P) mode. If Claude Desktop rejected `/etc/claude-desktop/managed-settings.json` for failing its ownership or permission checks, the reason is recorded there. Search the log for `managed-settings.json` to find it:

```bash
grep managed-settings.json ~/.config/Claude/logs/main.log
grep managed-settings.json ~/.config/Claude-3p/logs/main.log
```

The same log names any key that fails schema validation, so read it for key names as well. After fixing a rejected file, relaunch the app.